# Worked example: a first afternoon with the Claude Android widget

Priya grows vegetables on her balcony and often asks Claude about them from her Android phone. She has added the Claude widget to her home screen because it gives quick access to core Claude features from there: one tap starts a new chat, captures an image, or begins voice dictation.

**Adjusting the size.** After placing the widget, Priya decides she would like it larger. She drags its edges until it fits the space she has in mind. Resizing the Claude widget this way is optional.

**Asking about a leaf.** One of her tomato plants has yellow spots. Priya taps the widget's camera button, which starts a new chat and opens her camera immediately. She captures an image of the leaf and shares it with Claude for analysis.

**Dictating a question.** Later she wants to ask about watering and prefers to say the question aloud. She taps the microphone button, and since this is her first time using voice dictation from the widget, she sees a brief explanation of how automatic recording works. She reads it and then speaks her question.

The photo and the dictated question end up in two different conversations, because the camera button and the microphone button on the Claude Android widget each start a new chat when tapped.